A legal operations manager is filling out a vendor review form before her department adopts an AI tool. One line asks whether the documents her lawyers submit will end up shaping the vendor's future models, and she needs a precise answer for Claude.

The answer rests on Anthropic's commercial terms. Under those terms, customer content from Claude Team and Enterprise plans, the Claude Platform, and the API is by default not used to train Anthropic's models. She can enter that on the form, keeping the words "by default" and naming the covered products, because the commitment is stated for those commercial offerings. For her department, the practical step is to confirm that lawyers will work through a Team or Enterprise plan, or through the Claude Platform and API, so that their content falls under the commercial terms.